**When repository copies stay on your computer**

Claude Desktop names a repository whose files were left on your computer, not moved to your organization's server, in three situations: the files don't all fit, you have shared the Cowork project on the server, or the app signs in there using a shared key instead of as you. Otherwise, an import carries the unchanged copies over as ordinary files. If your work isn't imported at all, they stay behind with no notice. These rules govern a Cowork project's GitHub file copies, in organizations that deploy Claude Desktop with their own model provider and set up the GitHub connector.